**Where does an MCP group charter file live, and is there a template to copy?**

SEP-2149 (Final, created 2025-01-15) requires every Model Context Protocol Working Group and Interest Group to maintain a charter that follows its template structure. The charter is an MDX file in the modelcontextprotocol repository, and three paths matter:

```
docs/community/<group-name>/charter.mdx
docs/docs.json
docs/community/charter-template.mdx
```

The first path is where your group's charter is stored, with `<group-name>` replaced by the group's name. The second is the file the charter must also be added to. The third is the copyable version of the template, which you can use as your starting point. Interest Groups are not exempt, because the charter requirement covers both group types.